**`aws configure sso` keeps asking questions. What do I answer for Claude in Amazon Bedrock?**

That AWS CLI command saves a profile, a named set of sign-in settings.

```bash
aws configure sso
```

Enter any short session name, such as `my-sso`. Give the start URL and the IAM Identity Center Region from your admin, then `sso:account:access` for the registration scopes. Your browser opens for sign-in; if it doesn't, follow the printed instructions. Pick the account and role your admin named.

For the last three questions, Anthropic's setup tutorial uses `us-east-1` (US East, N. Virginia) as the profile's Region, `json` as the output format, and `default` as the profile name. The CLI falls back to the default profile when a command names none, so commands like `aws sso login` run as written.